**Unhiding Claude Science files so they move to Claude**

Unhide is the menu command in the standalone Claude Science app that lets a hidden file come over to Claude. It requires that you still have access to the app. Open the project's **Files**, select **Artifacts > Hidden**, and choose **Unhide** from each file's menu. Then quit the app and add your work to Claude again.